On a film set, the call sheet is a shared file that dozens of crew members revise all day. A production assistant app needs Claude to see each revision, though its users would not expect Claude to trust everything written there.

Such text reaches Claude only inside a `tool_result` block, including the first version, as a guard against indirect prompt injection. The Claude API allows two routes when the file loads or changes:

1. **Claude fetches it.** The app tells Claude to read the call sheet with a tool and includes none of the file's text in that instruction.
2. **The app writes the call.** After the next user message, it appends an `assistant` message with a `tool_use` block, followed by a `user` message whose `tool_result` block holds the text.

Both routes only add to the end of the conversation, as models with preserved thinking require.